**Conversation comment scopes in Zoom Revenue Accelerator**

`zra:read:list_conversation_comments`, `zra:update:conversation_comment` and `zra:delete:conversation_comment` are the granular OAuth scopes for handling comments on Zoom Revenue Accelerator conversations. According to the granular scopes reference in the partner-built Zoom plugin for Claude, the first is for reading comments, the second for editing one and the third for deleting one. Each is listed in an `:admin` form as well as unsuffixed.